**What retiring a project tag key does**

Retiring a tag key for Claude projects, such as a cost code, doesn't strip it from existing projects: each one holds on to its current value. What stops is assigning the key a new value on a project. The step can be reversed, which makes the key active once more. In the Compliance API activity feed, `GET /v1/compliance/activities`, both steps are `claude_project_tag_key_updated` activities, with `action` set to `archived` for the retirement and to `unarchived` for the return.